The on-demand webinar "How to control costs and show ROI for Claude Code on Google Cloud" covers best practices for controlling AI costs and names two of them. One is spend caps, which the webinar describes at three levels: by user, by team and by organization. The other is model access rules that are enforced centrally. The same session configures the Claude apps gateway on Google Cloud to govern spend and access.